An agronomy startup's assistant runs crop-yield models through async tools on the Claude Messages API, answering each slow call with `status: "running"` and sending interim output as progress updates. The team extended the sample Python loop based on the tutorial "Build an async tool loop", and now must choose where the "skip this update?" check belongs.

It belongs after `add_response`, the step that stores Claude's response. Claude calls the `wait` tool when it has nothing else to do, and the loop holds that call by leaving it unanswered. During a hold, the response isn't stored yet. `last_results`, which has the results in the last message while no response from Claude follows it, still has the results from before that response, so an earlier check reads stale data.

When the loop does skip an update, it keeps that update's output and sends no request.